Cost per completed task is the measure that Anthropic's guide to the anatomy of effective commerce agents recommends over cost per model call. Its reasoning is that a cheaper model that needs more turns, or fails more often, is not cheaper. When the comparison between models is close, and the cost fits the team's per-task economics and latency, the guide advises choosing intelligence, because quality is what drives adoption and retention.